Localizing a mobile app into many languages takes an agent a long time, and its developer wants a hard ceiling on how often the fast model asks a stronger one for help. A line in the prompt saying "ask at most three times" is his current workaround.

With the advisor tool (Messages API, beta header `advisor-tool-2026-03-01`), where an executor model consults an advisor model mid-generation, the integer parameter `max_uses` sets that ceiling per turn. Left out, the number of calls is unlimited.

```json
{"type": "advisor_20260301", "name": "advisor", "model": "claude-opus-5-6", "max_uses": 3}
```

A fourth call in the turn returns an `advisor_tool_result_error` with `error_code: "max_uses_exceeded"`. The request doesn't fail, and the executor carries on without more advice. Two conditions apply: a turn resumed with a resumption token (Resumable Messages, beta) gets the cap per request instead, and Managed Agents has no `max_uses` option.